A platform team bringing Claude Code controls to an organization begins with organization setup, which serves as the admin decision map. Settings and their precedence follow, then server-managed settings, permissions and sandboxing. Hooks and skills come next, with plugins and private marketplaces to distribute them, and after those managed MCP. The later steps are enterprise deployment, enterprise network configuration, monitoring with the analytics dashboard, the Compliance API and finally the security model. This rough rollout order comes from Claude Academy's AI-native SDLC playbook.